The MCP Registry's OpenAPI spec is a definition, offered alongside the registry's public REST API, that other MCP registries can implement. Implementing it gives Model Context Protocol (MCP) host applications a standardized interface to work with. Many downstream aggregators, such as server marketplaces, are expected to adopt it. Private MCP registries can implement it too and so benefit from existing host application support. The official registry is in preview.